**Our staff use Claude Enterprise and our engineers use Claude Platform. Is there one security tool that sees both?**

Valence Security does. Its integration with the Claude Compliance API gives security teams visibility into how Claude Enterprise and Claude Platform are used, including users, agents, MCP servers, connectors, and tools. Valence correlates that activity with identities and configurations across the rest of your environment, which helps teams detect risky behavior and remediate exposure.

The two products expose different data, though. Claude Enterprise provides conversation content, session content, and activity feed events through the Compliance API. Claude Platform provides activity feed events only, so its prompts and model responses are not available.